A Claude Enterprise (claude.ai) organization that holds an Analytics API key has access to a set of legacy endpoints for cost and usage data. That set is closed to Claude Console (Claude Platform) organizations, whose own legacy option is the separate Usage and Cost API. The Enterprise-only legacy endpoints are the cost and usage endpoints of the Claude Enterprise Analytics API.